# Worked example: Claude Code automation for an engineering team

An engineering group on a Team plan keeps most repositories on GitHub and one on GitLab. Its lead lists four needs and matches each to a Claude Code feature.

**Need 1: catch bugs before a teammate reads a pull request.** The lead picks Code Review, the integration that automatically reviews every pull request. Nobody has to remember to request it for a given change.

**Need 2: triage new issues from the CI pipeline.** For the GitHub repositories, the GitHub Actions integration runs Claude in the pipeline, which suits issue triage, automated PR reviews and scheduled maintenance. The GitLab repository uses the GitLab CI/CD integration, which plays the same role on GitLab.

**Need 3: give the whole group one shared Claude.** Claude Tag runs `@Claude` under the organization's shared identity, and an admin configures what it can access. The lead checks the plan first, since Claude Tag is offered on Team and Enterprise plans. The group's Team plan qualifies.

**Need 4: repeat a review prompt every day.** Scheduled tasks run a prompt on a recurring schedule. Setup means picking a frequency, and the task can run in the CLI, in Desktop or in the cloud.

The result, in short form:

| Need | Feature |
| :- | :- |
| Review on each pull request | Code Review |
| Claude in CI | GitHub Actions or GitLab CI/CD |
| Shared `@Claude` | Claude Tag (Team, Enterprise) |
| Daily prompt | Scheduled tasks |